# Support reply: an agent script that stops authenticating partway through the day

**Question.** "My Python script uses Claude Managed Agents (beta) on Amazon Bedrock. The SDK client couldn't pick up my IAM role's credentials, so a colleague gave me an `eval` command. It worked this morning and no longer does. Switching `AWS_PROFILE` changes nothing."

**Reply.** Start by upgrading the SDK to its latest version, which is the first remedy whenever the client can't obtain a role's credentials. The command that your colleague shared is the fallback for cases where upgrading doesn't help. It needs AWS CLI version 2, and `my-profile` stands for your own profile name:

```bash
eval "$(aws configure export-credentials --profile my-profile --format env)"
```

This copies the profile's credentials into the current shell, which explains both things you noticed. The copied credentials win over `AWS_PROFILE` in that shell, so editing that variable has no effect there. They also expire. Once they do, repeat the command and then restart the script.

If the credentials are fresh and requests still fail, check permissions, and check them on the correct role. The credentials in your shell belong to the role that signs requests. Sessions run as an IAM role too, and that role needs a different set of permissions. Claude Managed Agents defines its own `bedrock:` IAM actions, and AWS's guide to Claude Managed Agents gives the list for each of the two roles.

Confirm as well that the script sticks to the three resources that the SDK supports on Amazon Bedrock: `client.beta.agents`, `client.beta.sessions` and `client.beta.memory_stores` in Python. Those names hold even if a Claude Managed Agents guide that you copied from shows others.